**Why Claude Code's Artifact tool cannot be re-enabled from a settings file**

Once another settings file, the `CLAUDE_CODE_DISABLE_ARTIFACT` environment variable, or an organization's admin setting has disabled the Artifact tool in Claude Code, writing `true` in a settings file does not bring it back. That tool publishes session output as a private web page on claude.ai. Every settings file has the power to switch it off, and none has the power to switch it on again, since `true` counts the same as an absent key. The setting built this way is `enableArtifact`.